**Q: I'm building a lineage view of our signing keys from the compliance feed. How do I connect a replacement key to the key it replaced?**

Use the `platform_signing_key_rotated` activity from the Claude Compliance API's `GET /v1/compliance/activities` endpoint. It is logged when an in-memory signing key is rotated, and one record names both keys:

- `old_signing_key_id`: the tagged ID of the expired old key.
- `new_signing_key_id`: the tagged ID of the newly created key.
- `key_group_identifier`: the key group identifier that links the old and new keys.
- `algorithm`: the algorithm of the new key.

Two details matter for your view. The activity is defined for in-memory signing keys, and `algorithm` describes the new key, so don't attach it to the old one.

```
GET /v1/compliance/activities?activity_types[]=platform_signing_key_rotated
```